Delegation, Description, Discernment and Diligence are the four Ds of the 4D Framework. Nonprofit staff who want practical skills for collaborating with AI can learn them through this framework, applied to nonprofit work, on Claude Academy. The title to look for in the Claude for nonprofits collection is "AI Fluency for nonprofits".